A developer who wants to inspect a Managed Agents session on Amazon Bedrock from a shell can do it with one curl command. It targets the regional Bedrock host, sends the version and beta headers, signs the request with AWS SigV4 through `--aws-sigv4` and `--user`, and attaches the session token:

```bash
curl https://bedrock.$AWS_REGION.amazonaws.com/anthropic/v1/sessions/$SESSION_ID \
    -H 'anthropic-version: 2026-10-21' \
    -H 'anthropic-beta: managed-agents-2026-04-01' \
    --aws-sigv4 "aws:amz:$AWS_REGION:bedrock" \
    --user "$AWS_ACCESS_KEY_ID:$AWS_SECRET_ACCESS_KEY" \
    -H "x-amz-security-token: $AWS_SESSION_TOKEN"
```

The operation being invoked is the Claude API's beta Get Session (Amazon Bedrock) endpoint.